**Statistician by training here. How many repeats sit behind each point on Anthropic's SWE-bench Pro model-upgrade ladder?**

Between one and three, depending on the model. The upgrade ladder compares successive Claude models on a coding benchmark, and its default is one run per model. Claude Opus 5, Claude Opus 5.5, Claude Sonnet 5 and Claude Sonnet 5.5 each have two runs. Claude Fable 5 pools three runs from August 26, 2026. The rest, including Claude Opus 4.7, Claude Opus 4.8 and Claude Sonnet 4.6, rest on a single run each.

Two conditions are common to every point: each model ran at its shipped defaults, and each was counted over the same 478 problems. That problem set is Anthropic's own subset, so the scores are not comparable to the public SWE-bench Pro leaderboard.